In Claude Tag, the place where you ask Claude determines who else gets helped by the reply. A public channel lets colleagues read the answer, which saves them from asking again. A DM keeps the answer with you. The choice between the two is therefore also a choice about how many people the answer reaches.